Nine rate limiters can be named when setting or clearing a workspace override on the Claude API. They are `requests_per_minute`, `tokens_per_minute`, `tokens_per_day`, `output_tokens_per_minute`, `input_tokens_per_minute`, `input_tokens_per_minute_cache_aware`, `tool_uses_per_second`, `fast_itpmca` and `fast_otpm`. One of these strings goes in the `type` field of each item in the `limits` array sent to Set Workspace Rate Limits, `POST /v1/organizations/workspaces/{workspace_id}/rate_limits/{rate_limit_id}`, and the field's type is called `WorkspaceRateLimitType`.